Anthropic's webinar "Best Practices for Government: Expanding Claude Across Your Department", scheduled for January 20, 2027, had agenda items on people and on first steps. One item, "Who to bring in", was to identify for each area of a Claude rollout who can say yes and who does the work. Another, "How to get started", promised a simple roadmap together with a template worksheet that attendees could fill in for their own department.